A code migration that takes minutes or hours is awkward to expose as a tool. Amazon developers putting such migration tools behind Model Context Protocol (MCP) servers tracked jobs manually with two tools, `create` and `get`. That workaround forced models to keep state themselves and to poll repeatedly for completion. The case was cited as motivation in SEP-1686, the Tasks proposal of 2025-10-20, which is preserved as a historical record of the experimental tasks feature in the `2025-11-25` MCP specification.